**How can I get a Claude Managed Agent to have its work checked and fix it before it finishes?**

Use the outcomes feature, which Anthropic announced in public beta for Claude Managed Agents on May 6, 2026. You begin by writing a rubric, a description of what success looks like for the job. A separate grader then checks the agent's output against that rubric, and it does this in its own context window. The grader says what needs to change, and the agent takes another pass at the work. Outcomes is available under the standard `managed-agents-2026-04-01` beta header.